**Q: Yesterday some retries went through at full price because the credit token didn't apply. Can the discount be added retroactively?**

It can't. Under fallback credit, the Claude Platform beta (header `fallback-credit-2026-07-01`) that bills a refused request's cached tokens at the read price when you retry on another model, a retry that was served at the normal price is never credited later. That charge is final as far as the credit goes.

A rejection is different. When the API rejects a retry, that retry isn't billed at all. The costly outcome is therefore the retry that succeeds without the credit, which is what best-effort retries do when the token fails. Log `usage.fallback_credit.status.reason` to see why it happened.